A sailing-logbook developer draws one arrow from Claude to her server and labels it "login." Then she can't explain how the server learns which skipper is at the other end.

Sign-up from a connector uses two separate requests, the second inside the first:

- **Claude's request** goes to the logbook's authorization server. It asks for access to the person's account with the logbook.
- **The logbook's sign-in request** goes to `auth.claude.com`. It asks who the person is, and the person approves it on Claude's approval page.

Her diagram needs a second arrow, leaving her side for `auth.claude.com` while Claude's request is still being handled. When the skipper chose **Continue with Claude**, Claude's request carries `idp_hint=claude`, which asks the logbook to sign the person in with Claude. The whole flow is a Beta Service and can change during the beta.